Suppose a Claude Managed Agents agent should run shell commands and work with files but should have neither web search nor URL fetching, and you want the server to judge each tool call. Give it the prebuilt toolset with `auto` as the toolset-wide policy and list both web tools by name as disabled:

```json
{"tools": [{"type": "agent_toolset_20260401", "default_config": {"enabled": true, "permission_policy": {"type": "auto"}}, "configs": [{"name": "web_fetch", "enabled": false}, {"name": "web_search", "enabled": false}]}]}
```

Six tools stay available: `bash`, `read`, `write`, `edit`, `glob` and `grep`.